The renewal register used by the renewal-tracker skill (commercial-legal plugin, Anthropic's claude-for-legal repository) is a YAML file with one entry per agreement. The `status` field takes active, cancelled, renewed or lapsed. A sample entry, without its comments:

```yaml
- counterparty: "Acme SaaS Inc."
  agreement: "Acme Platform Subscription Agreement"
  signed_date: 2025-06-15
  initial_term_end: 2026-06-15
  current_term_end: 2026-06-15
  renewal_mechanism: "auto-renew annual"
  notice_period_days: 60
  notice_method: "email"
  transit_buffer_days: 0
  cancel_by_calendar: 2026-04-16
  cancel_by_effective: 2026-04-16
  send_by_effective: 2026-04-16
  cancel_by_roll_note: ""
  cancel_by_provenance: "[model calculation — verify against the notice clause]"
  price_on_renewal: "then-current list (uncapped)"
  annual_value: 48000
  business_owner: "jane@company.com"
  clm_id:        "IC-12345"
  docusign_envelope: "abc-123"
  status: "active"
  notes: "Pricing uncapped — revisit before renewal. Alt vendors: X, Y."
```

The `clm_id` and `docusign_envelope` fields apply if those systems are connected.